Since a refused hook is skipped in Claude Code, the call of a settings `mcp_tool` hook that is or may be the organization's is sent past the tier of person-installed plugins, including in the `.catch`. Ownership is read from `next.origin.hookOwner`. A related protection covers skills: where the organization has a person approve a skill, a person's plugin does not load it on its own. Both rules are applied at `tool.check` by sec-default, the security-default mod that ships inside Claude Code.